A logistics company runs a shipment-tracking assistant on its own servers. On Monday morning, no customer question gets an answer: short questions, long questions and test messages all end in a failed turn. The team runs self-hosted Claude Managed Agents, and its model calls pass through a model gateway, the service between the server and the model.

When every turn fails in this setup, start with two things: the model gateway's address and the model gateway's credential. Confirm that the server points to the right place and presents the right credential.

If both are correct, read the gateway's log. A gateway that refuses part of the request must be brought in line with the model gateway requirements. A gateway that refuses streamed calls also fails every turn for as long as streaming is on.